**Q: Marketing proposed "Tallybook, the official Claude integration" as our Linked billing app name. Any problem?**

Yes. The name of a Linked billing (beta) OAuth app can't place "official" next to "Claude" or "Anthropic", and that proposal does. It also can't start with "Claude", "Anthropic", or a look-alike of either.

Customers read this name when they approve the link, so open with your product's name. "Tallybook for Claude" follows the same pattern as "Example Analytics for Claude". Keep the name in mind for visuals too: if you haven't uploaded a logo in the Claude Console, customers see the app's initials where the logo would be.